**Put the value before `--bg` in Claude Code**

A session, name or ID should come before `--bg` on the Claude Code command line, for example `-w <name> --bg`. Since version 2.1.359 (January 5, 2027), the reverse order has exited with an error in some cases when no prompt accompanies it. The forms affected were `claude --resume --bg <id>`, `claude --teleport --bg <session>` and `claude -w --bg <name>`.